**Q: I've got citation data coming back from the Claude API and it's sitting in my logs doing nothing. What do people actually build with it?**

Its real value shows up in the user interface. Citations are the structured references that link Claude's claims to specific parts of your source documents, and you can turn them into interactive elements. One pattern is a citation marker next to a claim that users hover over to see exactly where the information came from.

An interface like that gives users three things. They can see that Claude's answers are grounded in actual source material, they can verify the information by checking the original document, and they can understand the context around each cited piece of information.